An engineering manager named Priya has picked her new hire and now faces two blank pages. One is the offer letter, with its pay details and terms. The other is her own notes on how to respond if the candidate pushes back on the numbers.

In Claude Cowork, the Human Resources plugin ships with a skill for this, `/draft-offer`. It drafts the offer letter with comp details and terms, and it comes already structured to draft negotiation guidance for the hiring manager as well. Priya adds the plugin and runs:

```
/draft-offer
```

The skill is meant as a starting point for an offer workflow. Priya can go on to tell Claude her own rules, such as her email tone, and save the result as a skill of her own. Where an admin manages plugins, the Human Resources plugin might not be available yet.